**Q: Which headers in the Claude SDKs carry more than one value, and how are the values combined?**

Two headers hold a list: `anthropic-beta` and `x-stainless-helper`. Each is comma-joined, so several values travel in one header, separated by commas. This rule appears in CLAUDE.md, the contributor guide of the anthropics/anthropic-sdk-typescript repository on GitHub, among the rules that the Claude SDKs share. The guide adds one instruction for `x-stainless-helper` in particular: merge it through the helper that already exists for that purpose. A contributor to `@anthropic-ai/sdk` who needs to add an `x-stainless-helper` value should therefore use that helper and not write separate joining code.